**I heard PwC made something for Claude that drafts subpoena responses from a team's own templates. True?**

True. PwC built the Subpoena Response Tool, an artifact (an interactive tool that teams use and share in Claude) in Anthropic's Claude for Legal gallery. It takes a team's precedents, standard objections and templates and turns them into automated, audit-ready first drafts. The stated aim is to let lawyers focus on the complex issues while responding faster. It is one of the artifacts that came out of Anthropic's partnerships for the gallery.